A student who joins a law school clinic and inherits a case needs the handoff memo written for it at the end of the previous semester. In Claude for Law School Clinics, the legal-clinic plugin in Anthropic's claude-for-legal repository, new students are shown the memos that match their assigned cases. This happens when the semester begins and the incoming cohort runs `/legal-clinic:ramp`.